# Questions and Answers: Reviewing Charts Before Report Assembly

These questions concern the initiating-coverage equity research skill in `anthropics/financial-services`, where Task 4 (Chart Generation) creates the charts and Task 5 (Report Assembly) places them in the report.

**Can a weak chart be left in the package on the assumption that it won't be used?**
Task 5 extracts the charts from Task 4's zip file and embeds all of them, 25-35 in total, in the final DOCX report. The report requires about one chart per 200-300 words. Every chart therefore serves a purpose, either in a specific analytical section or for visual storytelling and page density.

**What formatting does each chart need?**
Task 4's formatting checklist asks for styling that is consistent across the set, sequential figure numbers, clear titles and captions, and a source citation on every chart. Its success criteria add that charts must be accurate and auditable to the model or valuation data.

**A title is clipped and the image is blurry. What changes?**
Both fixes are arguments to the Python save call, `plt.savefig()`. The argument `bbox_inches='tight'` stops the cutoff, and `dpi=300` cures the pixelation.

**What removes excess white space around a chart?**
Calling `plt.tight_layout()` before the chart is saved.

**The axis labels run into each other. What are the options?**
Either rotate the labels, for instance with `rotation=45`, or make the font smaller.

**How should unprofessional colors be corrected?**
Task 4's troubleshooting guide offers two routes: adopt an established palette like Tableau10, or define custom corporate colors.